Whether it comes from a participant, the investigator or the study site staff, any failure to comply with a trial's protocol, its Manual of Procedures (MOP) or International Conference on Harmonisation Good Clinical Practice (ICH GCP) counts the same way, and the site is to develop corrective actions and put them in place promptly. The name for such noncompliance is a protocol deviation. That definition is example text under 10.1.10 of `FDA-Clinical-Protocol-Template.md`, the template in the clinical-trial-protocol skill of Anthropic's anthropics/healthcare repository.